The Working Group Lead is the link between a Model Context Protocol (MCP) Working Group and the Core Maintainers under SEP-2149 (Final, created 2025-01-15). The Lead escalates blocked decisions to Core Maintainers with clear context and, on a continuous basis, solicits feedback from one or more Core Maintainers on the group's general direction. The Lead also maintains the working group's roadmap and provides quarterly status updates to the Community and Core Maintainer Group. These duties come on top of those that all Leads hold.